While testing on her workstation, Helen notices in her terminal that a job she never started is running under her user. She is a robotics engineer, and she had launched the runner of a Claude Code self-hosted environment (public beta on Team and Enterprise plans), the process that executes cloud sessions on her organization's own machines.

She had left out `--lock-to-account`. Without that flag, the runner can take sessions that other people start, and it runs them with her access to the machine. To have it take only her own sessions, Helen adds the email address she uses at claude.ai:

```bash
claude self-hosted-runner --environment-secret-file '/etc/claude/environment-secret' --base-dir '<writable-dir>' --lock-to-account '<your-email>'
```

`<writable-dir>` stands for an absolute path dedicated to the runner. If her team later wants a runner to serve other people's sessions, the deployment should be hardened first, before the runner takes that work.